Tomasz maintains throwaway Windows test machines and asks Claude Code to clean up files near the root of a drive. The delete commands get denied, and adding a switch to his `settings.json` changed nothing.

The denial comes from a check in Claude Code's PowerShell tool. It blocks the `cmd` built-ins `rd`, `rmdir`, `del`, and `erase` when they target a system path, such as a drive root or the home directory. The variable `CLAUDE_CODE_DISABLE_POWERSHELL_CMD_RM_DENY`, set to `1`, turns that check off.

His settings edit failed because Claude Code ignores this variable when it appears in the `env` block of a settings file. He sets it in the shell instead, then launches:

```powershell
$env:CLAUDE_CODE_DISABLE_POWERSHELL_CMD_RM_DENY = "1"
claude
```

The variable works in Claude Code v2.1.283 or later. With it set, this check no longer denies those four commands on system paths.